`CLAUDE_CODE_SKIP_FAST_MODE_ORG_CHECK` and `CLAUDE_CODE_SKIP_FAST_MODE_NETWORK_ERRORS` are Claude Code environment variables that alter only the client-side check of fast mode availability. Neither grants fast mode to an organization that has it disabled. If the API rejects a fast mode request for that reason, Claude Code retries the request at standard speed and turns fast mode off. From then on, the `/fast` command reports that the organization has disabled fast mode.